**Is there a special method in Anthropic's Python SDK for getting a cited summary of text I've already split up?**

The ordinary `client.messages.create` call handles it. Build a user message whose `content` holds a custom content `document` block (your own text blocks, each one a citable chunk) with citations enabled, followed by a text block with the instruction. This Python example uses `claude-opus-5-6`:

```python
client = anthropic.Anthropic()

response = client.messages.create(
    model="claude-opus-5-6",
    max_tokens=1024,
    messages=[{
        "role": "user",
        "content": [
            {
                "type": "document",
                "source": {
                    "type": "content",
                    "content": [
                        {"type": "text", "text": "First chunk"},
                        {"type": "text", "text": "Second chunk"},
                    ],
                },
                "title": "Document Title",
                "citations": {"enabled": True},
            },
            {"type": "text", "text": "Summarize this document."},
        ],
    }],
)
print(response)
```

All active models support citations on the Messages API. The feature is not available in Managed Agents.